Pausing a Claude Code dynamic workflow (a script coordinating many subagents) and picking it up again both use the same key, `p`. For a single agent, there are two choices: restart it while it is running with `r`, or stop it with `x`. Ending the entire workflow also uses `x`, but with focus placed on the run and not on an agent. When a run did what was wanted, its script can be kept as a command with `s`. These controls belong to the progress view that `/workflows` opens.